When a Salesforce opportunity needs a clarifying note during a deal cleanup, the note takes the form of a fresh `Task` whose `Status` is Completed, never an edit to something already there. The material being reviewed for that check is the set of `Task` and `Event` records attached to the opportunity. This is how the notes check maps to Salesforce in the cleanup checklist of `crm-autopilot`, a skill in Anthropic's small-business plugin.